A developer building an online language school wants a dropdown where tutors choose the language they will teach in, so live captions match their speech. She needs to know which choices to offer and how to write them in code.

The Zoom Video SDK for Web names languages through the `LiveTranscriptionLanguage` enum, a fixed set of named values imported from `@zoom/videosdk`. The live transcription guide in the Zoom plugin, part of Anthropic's knowledge-work-plugins repository, lists ten of them: English, Spanish, French, German, Italian, Portuguese, Russian, Chinese, Japanese and Korean. The guide notes that the enum holds more values than these, so the ten are not the full set. Each value is written after the enum name:

```javascript
import { LiveTranscriptionLanguage } from '@zoom/videosdk';

const transcriptionClient = client.getLiveTranscriptionClient();
await transcriptionClient.setSpeakingLanguage(
  LiveTranscriptionLanguage.Korean
);
```